Law clinic students are meant to find the cases themselves, so the research roadmap from Anthropic's legal-clinic plugin points only to areas of case law. For a habitability question, the sample roadmap sends the student looking for the leading decision on the implied warranty of habitability and for cases on which conditions qualify. It also points to prerequisites such as giving notice, withholding rent or escrow, and to whether the remedy offsets rent owed or is a separate damages claim. The instruction, "Not cases — *areas*", appears in the `research-start` skill.